**Why a summary arrived in tagged sections nobody requested**

A sublease summary printed in the Claude Cookbook's August 2024 summarization guide is divided into `<parties involved>`, `<property details>`, `<term and rent>`, `<responsibilities>` and `<special provisions>`. Yet the prompt's instructions asked only for bullet points, no preamble and outer `<summary></summary>` tags, with three example summaries offered for guidance. Those examples used the sectioned layout, and Claude picked it up and applied it to a different document. The function involved, `basic_summarize_multishot`, uses `claude-sonnet-5-5`, and the effect it demonstrates is called few-shot or multi-shot learning.